**Completion summaries in sequential agent workflows**

A completion summary is the brief record that a Claude agent keeps after finishing one item in a sequential workflow. For a support ticket, the Claude Cookbook tutorial "Automatic context compaction" (November 24, 2025) gives its contents as ticket resolved, category and priority. According to that tutorial, this short record is all that later steps need, and the detailed workflow behind it should be discarded: the full classification result, the knowledge base search and the complete drafted response. The tutorial gets this outcome through automatic context compaction in the Anthropic Python SDK tool runner.